**Q: I figured the custom components in the email-agent demo are display-only. Can a user click something in one and have it do anything?**

They can be interactive. The UI State and Components Specification for the email-agent demo in anthropics/claude-agent-sdk-demos describes a component as a React component on the frontend, defined as a TypeScript/React file. It declares which UI state (the persistent application data) it depends on and specifies how to render that state. It can also include interactive elements that trigger actions. In the spending chart example, the config sets `stateId: "financial_dashboard"`, the component receives `state` and `onAction` props, and each category button calls this handler:

```typescript
const handleCategoryClick = (category: string) => {
  onAction('filter_by_category', { category });
};
```